Ravi teaches an evening programming class and projects his terminal onto a washed-out screen. In Claude Code, the colored code is hard to read from the back row, and a flick of his mouse wheel scrolls further than he means to.

Four Claude Code interface settings address the display:

- `tui` chooses the fullscreen or the classic terminal renderer.
- `wheelScrollAccelerationEnabled` can turn off mouse-wheel acceleration, and it applies to fullscreen rendering.
- `theme` picks the interface color theme, either a built-in one or a custom one.
- `syntaxHighlightingDisabled` turns off syntax highlighting in diffs and code blocks.

Ravi can stay in fullscreen, turn off acceleration, try a different theme, and drop the highlighting if it still doesn't read well. Each key can go in any settings file, including his user file, `~/.claude/settings.json`.